A thread client on the Claude API, Claude Platform on AWS, or Claude in Microsoft Foundry needs to notice the one response that delivers a summary and stops. Under beta threshold compaction, earlier responses are ordinary, and this one arrives when input tokens reach the trigger. It may also include server tool blocks, and its summary may be missing, shown as `null` in `content`, in which case no new message thread should be started from it. The signals are the `compaction` block and, when a summary was written, `stop_reason` `"compaction"`.